At which point should setup be allowed to run again after a change of certificate authority (CA), tunnel ID, or domain? For an MCP tunnel stack in Claude Enterprise on Argo CD with your own CA, the timing comes from the procedure that you are already following. When the tunnel ID or domain is new, use the sync that corrects a wrong MCP tunnel domain or ID. When the CA is new, use the sync inside "Replace your own CA". That one full sync carries the following chart value, which you then put back to `true`:

```yaml
setup:
  skip: false
```